**The `mkdir` and `chown` step for memory on a worker host**

This command prepares a host for memory stores in a self-hosted Claude Managed Agents environment, and it runs before the worker starts:

```bash
sudo mkdir -p /mnt/memory && sudo chown "$USER" /mnt/memory
```

It creates the parent directory and hands ownership to the current user. `EnvironmentWorker`, the Python, TypeScript or Go SDK worker, later creates each store's own directory beneath it, so those subdirectories must not be made by hand. The host must be POSIX (Linux or macOS only), and a case-sensitive filesystem is recommended.